The error `credential_host_restricted` points to a conflict between a new Claude Tag credential and a block entry, a domain entry that refuses Claude's requests to a host. It is returned when the credential being added is for a host that any of your Bundles blocks on port 443. A single Bundle with such a block is enough, and block entries match every port by default. The Claude Tag API is in beta and available to Claude Enterprise organizations only.